**Q: Quick check: in ext-apps, the handler that receives my tool's output gets assigned before I connect, not after?**

Right. Set `app.ontoolresult` before `await app.connect()`, because the result may arrive immediately after the connection is made. In an MCP app widget built on `@modelcontextprotocol/ext-apps`, this handler is the primary path for data coming in: it fires when the tool handler's return value is piped to the widget. The usual approach, shown in the `build-mcp-app` skill of Anthropic's `mcp-server-dev` plugin, is to parse the first content block's text as JSON:

```js
app.ontoolresult = ({ content }) => {
  const data = JSON.parse(content[0].text);
  renderUI(data);
};

await app.connect();
```